State management for Zoom Team Chat chatbots comes in two tiers in the samples reference of the Zoom plugin for Claude. Simple bots, the kind used in development, hold state in memory in a Map or Object. Production bots move that state into a database, with PostgreSQL, MongoDB and Redis given as the examples. The simple version takes one line:

```javascript
// Simple (development)
const userState = new Map();
```